**How to turn off location-enhanced features in Claude on a Team or Enterprise plan**

On Anthropic's commercial products, Claude may use a team member's IP address to work out a city/region-level location when that member uses a feature that benefits from it, for example a web search for local results. This collection is optional, and there are two ways to disable it.

*If you are an administrator*

1. Open the settings for your plan: the Enterprise Plan settings on an Enterprise plan, or the Team Plan settings on a Team plan.
2. Disable the usage of location data to enhance product features like web search.

*If you are a team member*

1. Open your own settings.
2. Disable the usage of your individual location data to enhance product features like web search.

*What stays on either way*

Both controls affect only the optional, feature-enhancing use of location. Anthropic separately infers a coarse-grained location at the country/region level for security and anti-abuse, and that inference cannot be toggled off by an administrator or by a member.

*Check which product you are on*

These steps apply to commercial products such as Claude for Work. Consumer products are treated separately: Claude Free, Pro and Max, including the use of Claude Code from accounts on those plans, have their own article in the Anthropic Privacy Center, apart from the commercial one titled "Does Claude use my team members' location?".